**Q: In the Zoom plugin's rest-api skill, my understanding is that I take Clips paths from the reference file and not from the examples folder. Is that correct?**

Yes, that is the intended split. In the partner-built Zoom plugin for Claude, the Clips reference file (`references/clips.md` in the rest-api skill) is meant for endpoint discovery and inventory: finding out which Zoom Clips API operations exist and what their methods and paths are. The skill's `examples/` folder, which the reference calls `../examples/`, is for orchestration patterns. The reference states that the examples are not the canonical source of path names. To confirm a path such as `/clips/{clipId}/comments`, use `clips.md`, whose methods and paths are generated from the official Zoom API Hub `paths` object.